Requests to replicate a worker-focused AI model were already reaching the National Domestic Workers Alliance from other industries and workforce communities, by the account of its Chief Strategy and Impact Officer, Alistair Stephenson. Those groups wanted help doing the same for their own workers. Stephenson also told Anthropic of growing recognition of the tool as "a pilot for what's possible when AI is built to serve working people." That tool is Ask Aya, the alliance's worker-governed support system built on Claude.